**Check the BAA's ZDR condition before routing PHI**

Some Business Associate Agreements (BAAs) cover protected health information (PHI) on the Claude API only while zero data retention (ZDR) is in use. For an organization with that kind of BAA, a workspace that has 30-day retention enabled is closed to PHI. This matters for Covered Models, such as Claude Fable 5.2 and Claude Mythos 5.2, which require 30-day retention unless the organization qualifies for ZDR with them. No PHI is sent until Anthropic support or the account team confirms that the solution is ready: a separate HIPAA-ready organization.